For a weekly report on denied AWS KMS calls, a developer at a parking-reservation app deletes certain rows by hand. They are the access-denied errors that Anthropic's checks of the company's key leave in CloudTrail, and he wants a rule to do the job.

On Claude Platform and Claude Enterprise, each check of a customer-managed encryption key (CMEK) adds four such expected errors. A correct filter matches all three of these values:

| Field | Value |
| --- | --- |
| `requestParameters.encryptionContext.associatedData` | `Y21lay12YWxpZGF0aW9u` |
| `userIdentity.accountId` | `915198916910` |
| `resources.ARN` | `arn:aws:kms:<REGION>:<AWS_ACCOUNT_ID>:key/<KEY_ID>` |

He fills in the region, AWS account ID and key ID of his own key. Matching on `associatedData` alone isn't enough: any caller can set that value, so a one-field rule could also hide denials that have nothing to do with Anthropic.